An esports tournament platform runs an agent that reads the team's GitHub repository and posts match-day notes to Slack. The logins for both services are already stored, and the developer needs each run of the agent to have access to them.

Claude Managed Agents (beta) keeps such logins in vaults. A vault contains credentials for the URLs of MCP servers, the outside tool servers that an agent declares. The link is made on the session: in the Anthropic Java SDK, `.addVaultId(vault.id())` on the `SessionCreateParams` builder attaches a vault. A session is not limited to a single vault and can attach one or more.

```java
var session = client.beta().sessions().create(SessionCreateParams.builder()
    .agent(agent.id())
    .environmentId(environment.id())
    .asyncTools(BetaManagedAgentsSessionAsyncToolsEnabledParams.builder().build())
    .addVaultId(vault.id())
    .build());
```

The attached vault or vaults should hold credentials for the server URLs listed on this agent. The agent definition itself carries no authentication.